**`idle` is not an end-of-run signal**

`idle` on a Claude Managed Agents session (beta) says nothing about whether its dynamic workflow runs have ended. A run that is running holds the session at `running`; an idle run does not. When every open run is idle, the session can report `idle` while those runs remain open. This happens at the budget, with `budget_reached`, or after an interrupt.